While setting up Claude Code through apt on an Ubuntu build server, Ingrid skipped straight from downloading the signing key to refreshing packages. Now `apt update` fails with `NO_PUBKEY BAA929FF1A7ECACE`, and she cannot tell what went wrong.

That error is what appears later when the download of the Claude Code signing key failed. The check that catches it early, and also confirms that the key belongs to Anthropic, comes before registering the repository on Debian or Ubuntu:

```bash
gpg --show-keys /etc/apt/keyrings/claude-code.asc
```

A fingerprint is the identifier gpg prints for a key. The only fingerprint shown should be `31DDDE24DDFAB679F42D7BD2BAA929FF1A7ECACE`. Ingrid confirms her network can reach `downloads.claude.ai`, downloads the key again to `/etc/apt/keyrings/claude-code.asc`, runs the `gpg` command, and continues only once the output shows that single fingerprint.